**A managed MCP setting extended to local, WSL and SSH Code sessions**

Code sessions in Claude Desktop can run on the device, in WSL, or over SSH. With the release of v2.42304.0 on 2026-10-15, all three kinds came under an existing managed configuration setting when an administrator had turned it off. That setting was `mcpPersistentAlwaysAllowEnabled`, and the extension concerned its `false` value.